**Agent hooks and `dontAsk` mode**

`dontAsk` mode is the mode in which Claude Code runs agent hooks, the experimental `type: "agent"` handlers that spawn a subagent with tools. In this mode, Claude Code denies commands that need approval. An agent hook told to run the test suite therefore needs an allow rule that covers the command. For a project tested with `npm test`, a suitable rule is:

```
Bash(npm test *)
```